A volunteer maintainer of a plugin directory wants to know which externally hosted listings have gone stale or changed hands. She is nervous, though, that an automated check might delete a listing on a false alarm while she is away.

The `owner-liveness-sweep` action in the anthropics/claude-plugins-community GitHub repository is built for that concern. It is a corpus-wide sweep, meaning it looks at all of the plugin marketplace's external github.com entries, checking source availability and verifying owners. It is also report-only. Findings are written to two places, the step summary and a findings JSON. The sweep never edits the marketplace and never removes an entry, so every listing stays exactly as it was until a person reads the findings and decides what to change.